Addepar MCP, the connector that brings a firm's Addepar portfolio data into Claude, is described on the Claude marketplace as having permission-aware access. In the listing's words, "Permission aware access helps limit the information retrieved to what each user is authorized to see." The claim concerns the information that the connector retrieves for each individual user.